Before approving a request from his team, an IT administrator wants to know where a new BlueConic connector for Claude would run, how it knows what their account offers, and whether it could change any records.

According to its Claude marketplace listing, BlueConic MCP runs locally. At startup it loads the OpenAPI specification of the tenant, the description of the API endpoints for the company's own BlueConic instance. It then exposes BlueConic's read-only GET endpoints as MCP tools, the operations that Claude can call.

That answers his three questions. The software runs locally, it learns the tenant's API from the specification it loads when it starts, and the tools it offers are read-only GET endpoints, so they retrieve BlueConic data without writing to it.